**Q: My tool behind Claude Code's `--permission-prompt-tool` allows a call and rewrites the input in `updated_input`. Those approvals are now refused. What changed?**

The field name is the problem. Claude Code 2.1.359 (January 5, 2027) changed `--permission-prompt-tool` to refuse an allow response whose `updated_input` differs from the tool's input. Since your responses put a rewritten input in that snake_case field, they are refused.

Send a changed input in the camelCase field `updatedInput` instead. In your permission tool, rename the key from `updated_input` to `updatedInput` wherever an allow response modifies what the tool will receive.